Thousands of near-identical entries flood the trace viewer whenever a crossword publisher runs its bulk clue generator. The editor-facing hint tool lives in the same Python process, and its records are the ones the team actually reads. The developer's first idea was to filter the bulk entries out afterwards.

The Anthropic Python SDK can stop them at the client. Constructing a client with `open_telemetry=False` turns off its OpenTelemetry spans, the records that tracing produces for each operation. The setting applies to that one client, so the bulk job gets its own:

```python
from anthropic import Anthropic

client = Anthropic()                            # hint tool
quiet_client = Anthropic(open_telemetry=False)  # bulk clue generator

message = quiet_client.messages.create(
    model="claude-opus-5-6",
    max_tokens=1024,
    messages=[{"role": "user", "content": "Write a crossword clue for OTTER"}],
)
```

Calls through `quiet_client` emit no spans. The hint tool's `client` is unaffected and is still traced through the registered tracer provider.